**Q: Which usage numbers should I watch to tell whether my Claude API agent's prompt caching is healthy, and how often?**

Read them from a warmed-up loop. `cache_read_input_tokens` should dominate regular `input_tokens`, and `cache_creation_input_tokens` should be roughly one turn's worth, not the whole conversation. Usage is the evidence here and code review isn't, so repeat the check after every change to how prompts are assembled.

Low reads normally point to a cache-breaker, something that changes the prefix between requests. Rule out two exceptions before hunting for one. Input that is mostly unique per-request payload can never cache, and misses can also be artifacts of concurrent batch processing. Neither of those is a breaker, and neither has a fix.